On a shared Linux research cluster, a physicist forbids writes to a not-yet-existing path in a colleague's directory that she cannot write to anyway. No placeholder appears there, and she asks whether the rule is working.

Anthropic Sandbox Runtime (srt) normally covers an absent `denyWrite` path with a mount point. It makes none in a directory whose refusal the user cannot lift: another user's directory it may not write, a read-only file system, an immutable directory. The sandboxed command cannot create the path either, so the deny holds without a mount. If the owner, an administrator or a remount lifts the refusal while a command runs, that command can create the path; the next one gets its mount point. A directory of her own that only its mode closes keeps its mount point, because the command could open it with `chmod`.